**Am I right that the Slack plugin's MCP server can't be run on my own machine?**

That's right for this plugin. The Slack plugin in Anthropic's knowledge-work-plugins repository is remote-server only: its configuration connects to the MCP server that Slack hosts at `https://mcp.slack.com/mcp`. According to the plugin's README, a local installation is neither required nor supported. Installing the plugin in the Claude Code CLI does involve cloning a repository locally, but the configuration you load from it still points to Slack's hosted server.